Three people on a support team give Noor three different instructions for opening the add-on screen in Claude Code. One says `/plugin`, another says `/plugins`, and the third says `/marketplace`. She asks which of them is right before she updates the team wiki.

All three work. In a Claude Code session, `/plugin` opens an interactive panel, and `/plugins` and `/marketplace` open that same panel. The name `/marketplace` refers to marketplaces, the catalogs that Claude Code installs plugins from, but it doesn't lead to a separate screen. These commands are typed inside a running session, so Noor's wiki entry tells readers to run `claude` first and then enter any one of them at the Claude Code prompt:

```text
/plugin
/plugins
/marketplace
```